A marketing agency's analyst, Dana, made the client label mandatory everywhere in Claude Desktop on 3P. A week later her dashboard still shows some spending with no client attached, including a daily report that a colleague scheduled months ago.

This is expected behavior for usage tags (beta), the cost labels that administrators define in `usageTags` and users fill in. When a tag has `chatsAndSessions` set to `required` (Claude Desktop 19.28495.1 or later), the first message of a chat or session outside a project waits until the tag has a value, and so does the creation of a scheduled task. The setting isn't a guarantee. A scheduled task that already exists doesn't ask for the value, for example, so usage without the tag can still reach the collector that receives the agency's telemetry. Dana's dashboard should keep a row for untagged usage.